**Fields of `user.define_outcome`**

`user.define_outcome` states a goal for a session in Claude Managed Agents, which is in beta. Besides `type`, the event has three fields. `description` gives the goal in words, `rubric` supplies the criteria as text or as a file, and `max_iterations` caps the number of iterations.

```json
{
  "type": "user.define_outcome",
  "description": "Build a DCF model for Costco in .xlsx",
  "rubric": { "type": "file", "file_id": "file_01..." },
  "max_iterations": 5
}
```

Here the deliverable is a spreadsheet, the rubric is referenced by file ID, and the limit is five iterations.